A managed-services technician writes one silent cleanup script for a client's Windows PCs and gets inconsistent results. Some machines keep the hidden profile folder, and others aren't touched at all.

Two flag rules of the now-closed Claude Science desktop app explain it. In version 0.1.73 and later, this command keeps the default data folder (`%USERPROFILE%\.claude-science\`) if the data directory is outside it, because `--quiet` is used without `--yes`:

```
claude-science uninstall --purge --quiet
```

On versions earlier than 0.1.73, adding `--yes` backfires: they reject that flag and then remove nothing. Her script should choose its flags by app version. She also needs care on 0.1.72 and earlier, where `--purge` deletes the data directory wherever it is without asking to confirm. The flag should stay out unless members' work is meant to be deleted.